Last Thursday a freelance web developer spent hours with Claude in Claude Desktop's Code tab reworking a client's checkout page. Today the client has a follow-up question, and that conversation is no longer in her list. She is about to begin again and explain the whole project from memory.

Before she does, she should try "Find missing sessions". Claude Desktop v19.39161.1 (2026-12-17) added it to the page that lists all of a person's Code sessions, and it brings back sessions that disappeared from the list. Its reach is the computer in use: it restores sessions on this computer. She did the checkout work on her desktop PC, so she opens the sessions page there and chooses "Find missing sessions".